**Q: I assumed only page body text was risky. Can I pass titles, URLs and downloads from the Anthropic TypeScript SDK browser toolset straight to the rest of my app?**

Not without checking them. Everything a page returns through `browser_toolset_20260801` is untrusted, and that includes titles, URLs, file names and downloaded files. Never execute them, store them as trusted or forward them unchecked.

Don't count on the SDK to scrub addresses either. URLs reach both the model and your `confirm` approval callback unredacted, including any credentials embedded in them and the bodies of `data:` URLs. When `confirm` shows a URL to a human approver, escape every invisible character, so that what the person reads is what runs.